**An agent that keeps asking permission to continue**

A small studio hands Claude Sonnet 5.5 a four-part refactor of its mobile game's save system and goes to lunch. On returning, the developers find part one finished and a message asking whether to proceed with part two. The agent runs at `medium` effort.

This is known behavior. Effort is the Claude API setting that controls how much the model thinks, and on agentic coding tasks at `low` and `medium`, Claude Sonnet 5.5 sometimes checks in before the work is complete. The check-in can take several forms: a pause to confirm a plan, a question that the model could have answered itself, or a stop after one piece of a multipart task.

A higher effort level is the first thing to try. For this studio, that means rerunning the refactor with `effort` at `high`.